**Q: Limits on Claude profile fields? Name, bio, links, picture.**

For a Claude profile (in beta on Ultra plans), the limits are:

- **Name:** optional, up to 50 characters, with no @ sign.
- **Bio:** up to 280 characters.
- **Links:** one each for X, Threads, GitHub, and your website.
- **Photo:** click your picture to upload a PNG, JPEG, or WebP file up to 10MB, or choose an avatar.

The profile photo is also your Claude account photo, so a change applies to both. Adding or changing your name, bio, or links requires a paid plan, and if your only paid plan is Team or Enterprise, you may only be able to edit the bio and photo.